Adoption gates decide whether a candidate change is kept in an eval-driven cost-reduction search for a Claude-powered app. There are three: quality band, cost margin and mechanism. A candidate, whether a prompt edit, an effort cut or a model swap, is adopted only if all three pass. The gates are registered before round 1, so the criteria exist in writing before any candidate has been measured.